# Change review: a hand-written macOS profile for Claude Desktop

**Proposed change.** An IT engineer wrote a `.mobileconfig` file (a macOS configuration profile) by hand to manage both Claude Desktop and Claude Code through the company's MDM. The draft has one `com.apple.ManagedClient.preferences` payload that lists `com.anthropic.claudefordesktop` together with Claude Code's preference domain. The engineer also attached a second `.mobileconfig`, exported from Claude Desktop, as a possible replacement.

**Comment 1, blocking: split the payload.** Move `com.anthropic.claudefordesktop` into a payload that holds no other preference domain, Claude Code's included. With several domains in one `com.apple.ManagedClient.preferences` payload, macOS can apply one of them and drop the rest, and it raises no error when that happens.

**Comment 2: name the install level.** The MDM places the profile in the Managed Preferences locations automatically, so the change needs no step that copies files there. The level does need a decision. Installed for the whole computer, the profile is a machine profile; installed for one user account, it is a user profile. Some MDMs label these choices computer level and user level. Choose the whole computer, because each Mac should get one machine profile with the complete Claude Desktop configuration.

**Comment 3: check the exported file.** If we use the exported `.mobileconfig` instead, open it before the upload and confirm that `PayloadScope` is `System`. Any other value has to be changed to `System` first.

**Comment 4: keep profile installation with the MDM.** Add Apple's `allowUIConfigurationProfileInstallation` restriction with the value `false`. Record two details in the ticket: the restriction applies on macOS 13 and later, and it also prevents users from installing certificates themselves.